An engineer automating website release checks wants Claude to run shell scripts, adjust config files and click through the staging site. Her draft defines three home-made tools: one for commands, one for file changes and one for clicks.

Standard dev operations like these are covered by Anthropic-schema client tools on the Claude API. Anthropic publishes the schema and the application handles execution. `bash` runs shell commands, `text_editor` edits files, and `computer` and `browser` control a desktop or a browser.

The schemas are trained-in: Claude has been optimized on thousands of successful trajectories using these exact signatures, so it calls them more reliably and recovers from errors more gracefully than with a custom tool doing the same job. Execution stays with her code, which receives each `tool_use` block, performs the operation and sends back a `tool_result`.